Which steps happen in a browser and which happen on our own machines? A film post-production house is writing a runbook for linking a Claude agent to its private render-queue MCP server, and the author needs two columns.

MCP tunnels on Claude Platform (research preview, access by request) divide along that line. The Claude Console column has four items:

- creating the tunnel
- registering your CA certificate
- retrieving the tunnel token
- attaching the upstream MCP servers, here the render-queue server, to an agent

The second column is the tunnel stack, which runs inside the studio's own network. It is deployed either with Helm or with Docker Compose.

Both columns are needed. Creating the tunnel in the Console establishes no connectivity until the stack dials in with the tunnel token and a CA certificate is registered.